**Rebuilding a key that somebody removed**

Ines maintains a nightly reporting job, and this morning she found that the limited-permission key it used is gone. Nobody wrote down what the key was allowed to do, and she wants those details before asking for a replacement.

Anthropic's Compliance API records the event as `scoped_api_key_deleted`, meaning a scoped API key was deleted. She requests it from the activity feed:

```
GET /v1/compliance/activities?activity_types[]=scoped_api_key_deleted
```

Each activity includes `api_key_id`, the tagged ID of the deleted key, and `api_key_name`, its name. Ines finds her key by matching the name. The `scopes` array of strings lists the scopes the deleted key had, which is the information she is after. That array is optional, so it may be missing from a given record. The activity also has an `actor` field.